When a user asks for a database or data service such as PostgreSQL, an agent may be starting with nothing set up, possibly not even an Aiven account. The Aiven plugin for Claude includes a skill intended for that situation: it aims to bring the agent to a working Aiven service whether or not an account exists, with no pause to wait for a human. The skill is named `aiven-getting-started`.